Recipes laid out with ingredients and steps, and a visual in reply to a weather question, are purpose-designed formats that Claude began using for some topics earlier in 2026. Direct interaction with apps like Figma, Canva and Slack inside a discussion is another improvement Anthropic listed. On March 12, 2026, Anthropic placed a new beta feature in this same set of changes to Claude's responses: in-line interactive charts, diagrams and visualizations.